**Q: I've had enough of chart images I can't change and one-off plotting scripts. My understanding is that the Flourish Connector for Claude gives me a live chart I can keep editing. Is that correct?**

Yes, that matches what its Claude marketplace listing claims. The listing says "No screenshots or throwaway code" and describes the output as interactive, editable charts. One condition applies to what you can do with them: the charts come with the access, collaboration, branding and publishing features that your plan includes. The listing ties those four kinds of features to your plan, so what is available to you depends on the plan you have.